Mei, the Slack workspace admin at a language school, types `@Claude connect` into the staff channel and receives no code. Slack instead shows a notice saying that Claude isn't in the channel.

She is in the middle of pairing for Claude Tag, the Team and Enterprise feature that has Claude working in Slack channels. Pairing needs a code that links the Slack workspace to a Claude organization, and the command that produces it expects Claude to be in the channel. Mei skipped the invite, which is normally done with `/invite @Claude`.

The notice includes an **Add Them** button. Mei clicks it to bring Claude into the channel, then sends `@Claude connect` a second time, as a new message with no other text. Claude's reply, visible only to her, contains the pairing code, which works once and expires after 15 minutes.